**One slow approval blocks everything else**

*My Python client for Claude Managed Agents handles tool calls one at a time. While a reviewer thinks about call A, call B just sits there. How is this supposed to be structured?*

Use asyncio and give every piece of work its own task. Anthropic's reference custom tool loop uses the async client and makes each approval prompt and each tool execution a separate task in an `asyncio.TaskGroup`, so calls are answered side by side:

```python
sessions = AsyncAnthropic(max_retries=10).beta.sessions

async with asyncio.TaskGroup() as group:
    group.create_task(confirm(call_a))  # asks the user
    group.create_task(run(call_b))      # executes the tool
```

Here `confirm` and `run` are your coroutines, and the functions they call to prompt the user or execute the tool must be `async` too. The loop needs Python 3.11 or later and `anthropic` 2.19.0 or later.